**My colleague signed out of Claude in Word on our shared PC, and now my Outlook chats are gone. I thought signing out only affected the person doing it.**

For Claude for Outlook data, it affects everyone who uses that storage. When a user signs out of Claude for M365 in Outlook, or in an Office app that shares Outlook's storage, the add-in deletes every user's Claude for Outlook data in that storage, not only the data of the person signing out. If Word shares Outlook's storage on that PC, your colleague's sign-out covered your Outlook conversations too.

The deletion happens immediately after the user confirms the sign-out, and it cannot be undone because no server keeps a copy. Conversations in Excel, PowerPoint, and Word are kept.